**Q: We've got a study sitting in our substantiation folder. That should be enough for marketing-claims-review to pass a claim, shouldn't it?**

Not on its own. The marketing-claims-review skill, from the product-legal plugin in Anthropic's claude-for-legal repository, tells Claude to work out what substantiation the specific claim requires, not just whether some evidence exists on file. The questions it names are who measured it, when, with what sample size, and whether the basis is apples-to-apples. Implied claims and comparative claims are flagged for heightened scrutiny. Claude is also told to verify that the standards it applies are current, because, according to the skill, endorsement and review guides have been updated recently and continue to evolve.